**Q: Lots of our Claude Code hook registrations list a plugin literally called "third-party". Is that one plugin? How do I count the real ones?**

It's a placeholder that may cover many plugins. On the `claude_code.hook_registered` OpenTelemetry event, hooks whose `hook_source` is `"pluginHook"` get a `plugin.name` attribute. For plugins that come from neither the official marketplace nor the built-in bundle, Claude Code writes `"third-party"` there unless `OTEL_LOG_TOOL_DETAILS=1` is set.

To count them without names, use `plugin_id_hash`, which those same `"pluginHook"` events include. It is a deterministic hash of the plugin's name and marketplace, and it goes only to the exporter you configured. Counting distinct hash values gives you the number of contributing plugins. If you do want real names, set `OTEL_LOG_TOOL_DETAILS=1`.